At a game studio, every move to a newer Claude model has gone the same way. Someone makes the change, and then two or three follow-up commits fix the things that were missed. The lead programmer, whose team works in JetBrains IDEs, would like the first attempt to be closer to right.

JetBrains bundles the claude-api skill, a set of knowledge about writing Claude API code. JetBrains said that with the skill, developers on JetBrains IDEs and Junie can turn a Claude API upgrade into a guided IDE workflow. By JetBrains' account, this gives teams a stronger first pass and helps them avoid version-specific mistakes that normally show up in cleanup rounds. The example JetBrains offered was a migration to Claude Opus 4.7.